An agent that acts unattended cannot count on its user being present to give direction, so any instructions about its behavior have to carry over from one period of work, called a run, to the next. The recommended fix is a dedicated file of user instructions that loads whenever a run begins. Alongside user notes, past messages, and task progress, these instructions make up the four kinds of memory that William Hu lists in Anthropic's November 13, 2026 guide "Building always-on agents."